Before a family conference, a sixth-grade teacher expects a parent to ask why her son is in a particular group and whether he is stuck there. The parent may also ask what he does when he finishes early.

Two sections of the social studies teacher plan from Anthropic's `k12-lesson-differentiation` skill hold the answers. Flexible Grouping lists current tier assignments and the evidence or basis for placement, such as a prior sourcing task or exit ticket, or "Default profile applied — no diagnostic data available". It must also state explicitly that groups are revisable after the formative check.

Anchor Activity repeats the student-facing early-finisher task printed on every worksheet, pulled in with `from_shared: anchor_activity` so the wording is the same. It adds one teacher-only line explaining when to deploy the task and why it requires disciplinary reasoning.